A junior analyst's forecast rests on a revenue figure from a company filing and a growth rate his manager gave him, and whoever opens the workbook next will want to know where each came from. Anthropic's xlsx skill, in the anthropics/skills repository, tells Claude to document every assumption and hardcoded number (a value typed in instead of calculated) where the reader will see it. That place is either a cell comment or an adjacent cell at a table's end. When a real source exists, it is cited, and the skill gives this pattern:

```
Source: Company 10-K, FY2024, Page 45, Revenue Note, [SEC EDGAR URL]
```

The growth rate has no such citation. For a number that came from the user, the skill's instruction is to say so plainly.